Mehmet's company uses Claude Platform on AWS, and his shell holds AWS credentials. He found a snippet for listing Workspaces that sends an Anthropic API key to `api.anthropic.com`, which doesn't match his setup.

On Claude Platform on AWS, List Workspaces uses a regional host and SigV4, the AWS request-signing scheme that curl applies through `--aws-sigv4`:

```bash
curl https://aws-external-anthropic.$AWS_REGION.api.aws/v1/organizations/workspaces \
    -H 'anthropic-version: 2026-10-21' \
    --aws-sigv4 "aws:amz:$AWS_REGION:aws-external-anthropic" \
    --user "$AWS_ACCESS_KEY_ID:$AWS_SECRET_ACCESS_KEY" \
    -H "x-amz-security-token: $AWS_SESSION_TOKEN" \
    -H "anthropic-workspace-id: $ANTHROPIC_AWS_WORKSPACE_ID"
```

The path is still `/v1/organizations/workspaces`. The region appears twice, once in the hostname and once in the signing string, which ends in `aws-external-anthropic`. His access key ID and secret key go to `--user`, joined by a colon. The session token goes in the `x-amz-security-token` header, and the `anthropic-workspace-id` header carries the value of `ANTHROPIC_AWS_WORKSPACE_ID`.